**I'm new to this and want some code to start my own Claude project from. I figured I'd just fork one of the demos in anthropics/claude-code-playground and build on it. That's what they're for, right?**

No, that isn't their purpose. The README in the `demos` directory of Anthropic's claude-code-playground repository says plainly that the demos are not starter templates to fork. They exist to show a result and explain how Claude was prompted to produce it. For starter templates, the same README sends you to a different GitHub repository, anthropics/claude-quickstarts, at https://github.com/anthropics/claude-quickstarts. The playground demos also come as-is from the Anthropic DevRel team, with no support and no guarantee that they still work.